# Then and now: five authentication behaviors of the Anthropic Go SDK

Go SDK v2 is built for Claude API version `2026-10-21`. Its credential options are `option.WithAPIKey`, `option.WithAuthToken`, `option.WithConfig`, `option.WithProfile` and `option.WithFederationTokenProvider`.

**Two options on the client.**

```go
client := anthropic.NewClient(
	option.WithAPIKey(apiKey),
	option.WithProfile("work"),
)
```

*v1:* the API key was sent and a warning was logged. *v2:* it is an error, and because `NewClient` has no error to return, each request from this client fails with it. The same trap is reachable with one visible option: `NewClient` applies `anthropic.DefaultClientOptions()` itself, and if you also pass that result, the credential it picked up from the environment is counted as passed by you.

**A config, profile or federation option while variables are set.** *v1:* `ANTHROPIC_API_KEY` and `ANTHROPIC_AUTH_TOKEN` took priority over those three options. *v2:* your single option is used untouched, and no credential is read from the environment or from a profile on disk.

**A token for a single request.** *v1:* `option.WithAuthToken` needed `option.WithHeaderDel("X-Api-Key")` beside it. *v2:* a credential option on a request stands in for the client's credential on that request, and the deletion can go.

**`option.WithConfigQuiet`.** *v1:* it silenced the competing-credentials warning. *v2:* with that warning removed, it is a deprecated equivalent of `option.WithConfig`.

**`ANTHROPIC_CUSTOM_HEADERS` and `ANTHROPIC_WEBHOOK_SIGNING_KEY`.** *v1:* read only if no credential existed in the environment or in a profile on disk. *v2:* applied to all clients that `anthropic.NewClient` builds.